`name` is the only body parameter accepted by Update RBAC Group, the beta Claude API endpoint `POST /v1/organizations/rbac_groups/{rbac_group_id}` for Claude Enterprise organizations. It carries the name of the RBAC Group. The parameter is optional, and its type is string or null. A string value has a `minLength` of 1 and a `maxLength` of 255, so it must contain between 1 and 255 characters.

```json
{
  "name": "Engineering"
}
```